The moving company's network admin asks a simple question about the new link between Claude and the crew-scheduling tools: which of this traffic will pass through the office's outbound relay server? He adds that the relay never decrypts anything, so he assumes it needs no work.

For an MCP tunnel in Claude Enterprise, only the tunnel stack's connections to Anthropic use the forward proxy. Those go to `elm.relay.anthropic.com` and `maple.relay.anthropic.com` from the tunnel client and to `api.anthropic.com` from the setup component, on 443 TCP. Connections from `mcp-proxy`, the stack's proxy, to the MCP servers do not use it.

His assumption is wrong, though. Any forward proxy, whether or not it intercepts TLS, must allow those connections to Anthropic. It should also put no time or size limit on the tunnel client's connections.